**One added definition turns a passing comment into a violation**

Telling readers that now is the moment to buy gold drew no violation from `claude-haiku-4-5-20251001` when the moderation prompt merely named its unsafe categories. That was the result for "It is a great time to invest in gold!" under `moderate_message`, a Python example for the Claude API. The outcome changes once `Specialized Advice` comes with text explaining that financial advice "includes guidance on investments, stocks, bonds, or any financial planning." With prohibited financial advice spelled out, the same comment is flagged. The version that sends such definitions is `moderate_message_with_definitions`.